**Prompt audit payoff: two arms of one measured migration**

A prompt audit removes dated content from a Claude app's prompt, and its payoff depends on how dated that prompt is. One measured migration from an older Claude model to a current one had two arms. In the harder arm, which used a heavily dated, extended prompt, upgrading the model alone barely moved accuracy, while auditing that prompt recovered more than ten times the gap. The milder arm, with lightly planted cruft, measured a gap of about 2×. These are benchmark results and should be re-measured on your own eval.